A dataset stored in a local directory or hosted on Hugging Face Hub can be brought into FiftyOne, the open-source platform by Voxel51, by asking Claude. Supported formats include COCO, YOLO, VOC and KITTI, among others, and datasets can also be exported to popular formats. Importing and exporting are handled by the core data skills of the FiftyOne plugin in the Claude plugin marketplace.